An old deployment note mentions a federation rule that Mei cannot find. She listed her organization's rules through the Claude API, read every page of results, and began to suspect that the rule never existed.

It may simply have been archived. List Federation Rules (`GET /v1/organizations/federation_rules`, in the beta organization API) leaves archived rules out by default, because its optional boolean query parameter `include_archived` defaults to false. Setting it to true brings them into the results:

```bash
curl "https://api.anthropic.com/v1/organizations/federation_rules?include_archived=true" \
    -H 'anthropic-version: 2026-10-21' \
    -H "Authorization: Bearer $ORG_ADMIN_TOKEN"
```

Here `$ORG_ADMIN_TOKEN` holds an OAuth access token with the `org:admin` scope; an Admin API key is not accepted. Mei can then look at each rule's `archived_at` and `archived_by_actor_id` fields, both of which appear in the endpoint's example response.